**`skills` entries in `anthropic_beta_bedrock_agent`**

`skills` lists the folders of skills available to an agent in `anthropic_beta_bedrock_agent`, the Anthropic Terraform provider's resource for a Managed Agents agent on Amazon Bedrock. An entry can use the optional `s3_mount` attribute or the optional `sandbox_path` attribute. `s3_mount` has three optional fields: `mount_path`, `s3_uri` and `region`. The last is the AWS Region of the bucket, such as `us-east-1`.

```terraform
skills = [{
  s3_mount = {
    mount_path = "/mnt/skills"
    region     = "us-east-1"
    s3_uri     = "s3://bucket/folder/"
  }
}]
```